**What can the code do between tool calls, besides loop?**

*Evaluating the feature:* I get that Claude can batch calls in a loop. Is there more to it, or is that the whole trick?

*Answer:* There's more. Programmatic tool calling on the Claude API lets Claude write code that calls your tools inside a code execution container (tool version `code_execution_20260120` or later, on supported models such as `claude-opus-5-6`). Three further advanced patterns follow from that:

- **Early termination:** the code stops once its success criteria are met, such as quitting at the first healthy endpoint.
- **Conditional tool selection:** an earlier result decides the next tool, such as file size choosing between a full read and a summary.
- **Data filtering:** only the relevant part of a tool's output is printed, such as the error lines of a log.